**I'd rather not write a filter for thinking blocks. Is there a setting?**

*My flow: token-threshold compaction on the Claude API, pause, put the last three turns back. The model has preserved thinking.*

There is. With compaction at a token threshold (beta), turns you reinsert after the summary don't keep their thinking on models with preserved thinking, so it has to go one way or another. This setting lets the API drop it:

```
prefix_mismatch_behavior: "drop_block"
```

The alternative is the filter you want to avoid: stripping the thinking from the reinserted turns in your own code. Neither route saves the thinking. If those three turns must retain it, compaction on demand (also beta) supports that under specific conditions.